An IT administrator at a veterinary clinic copied her identity provider's key address into a config file by hand and isn't sure it belongs to the right provider. She would rather have the server look it up.

A token verifier for the Model Context Protocol (MCP) Python SDK can do this in its constructor. It fetches the authorization server's metadata, raises a `RuntimeError` if the `issuer` differs from the expected `ISSUER`, and builds PyJWT's key client from `jwks_uri` with `timeout=5`:

```python
class JWTTokenVerifier(TokenVerifier):
    def __init__(self) -> None:
        metadata = httpx2.get(METADATA_URL).raise_for_status().json()
        if metadata["issuer"] != ISSUER:
            raise RuntimeError(f"Unexpected issuer: {metadata['issuer']}")
        self.jwks_client = jwt.PyJWKClient(metadata["jwks_uri"], timeout=5)
```

`METADATA_URL` is where the metadata is published, such as `https://auth.example.com/.well-known/oauth-authorization-server`. Because the fetch happens at startup, the server exits if the authorization server can't be reached.